Say you pass a vault secret into your configuration through a variable and hand it to `secret_value_wo` or `token_wo` on an `anthropic_beta_vault_credential`. In the Anthropic Terraform provider, which is in beta, those arguments are write-only, meaning Terraform sends the value to the API without recording it in plans or state. The variable's own declaration needs attention too. Variables that supply write-only arguments should include `ephemeral = true`:

```hcl
variable "vault_secret" {
  ephemeral = true
}
```